`file_id` is the handle through which a Claude Messages API request points at a file held by the Files API. A developer uploads the file one time, receives an ID for it, and then writes that ID into a content block of each request that needs the file. The bytes are not uploaded again for each call. In TypeScript, the reference sits in the block's `source`, where `uploaded` is the object that the upload call returned:

```typescript
{ type: "document", source: { type: "file", file_id: uploaded.id } }
```